**Lab notebook: looking around after a 300-contract workflow run**

*Setup:* Claude Managed Agents (beta), with dynamic workflows turned on so that the agent can write a program that runs many agents. I asked which of 300 contracts have a change-of-control clause.

**While it ran.** `workflow_run.created` announced two phases, "Read the contracts" and "Reconcile the findings", and `workflow_run.status_running` came after it. Phase events and `session.thread_created` events arrived as the work went on. Threads are opened by the server when the workflow needs them, one per agent.

**How the agents reach the contracts.** I made no per-thread copies. A run's threads all use the session's sandbox and its files, and a mounted memory store's files count among them. Conversation history is the part that each thread keeps to itself.

**The ending.** `workflow_run.status_ended` reported `{"type": "completed"}`. The agent gave its answer, 41 of 300, and `session.status_idle` followed with `end_turn`.

**Thread list afterward.** Each of the run's threads was still listed, with status `terminated`, although I had archived nothing. The server does this no later than the run's end and may act earlier, once a thread has returned its result or the run is done with it. Had one still been running or waiting on my client, the server would have stopped it first.

**Getting the program.** Both conditions now held: the run had ended and the session was `idle`. I sent this `user.message`:

```text
Print the workflow that you started the run with, word for word, in one code block. Do not start another run.
```